Priya runs internal tooling at a design agency. Every month she messages team leads to ask which shared chat workspaces they still use, then pastes the replies into a spreadsheet. She would prefer to get that picture from a script.

The Anthropic Python SDK has an organization analytics method for chat projects. `client.organization.analytics.apps.chat.projects.list(**params)` lists chat project activity for the organization, so she no longer depends on hand-collected answers.

```python
# client: an Anthropic Python SDK client
page = client.organization.analytics.apps.chat.projects.list(**params)
```

The call sends GET /v1/organizations/analytics/apps/chat/projects and returns `SyncPageCursor[AnalyticsProjectActivity]`, a cursor-based page of project activity records. The accessor is nested more deeply than its neighbors: `projects` sits under `analytics`, then `apps`, then `chat`, in the same order as the URL segments.